A help desk technician, Rafael, gets a call from a developer whose Claude Code says `Not logged in`. Rafael opens the log of the company's relay server to see why the request was rejected, and finds no new entry at all.

The empty log is the clue. Behind an LLM gateway, a server that forwards Claude Code requests to a model provider, `Not logged in` with nothing new in the gateway log means that no gateway credential is in use. A login screen means the same thing, unless it is the **Sign in to your organization's gateway** screen used for company sign-in.

Rafael checks that the settings file or variables arrived on the developer's machine. The **Status** tab of `/status` helps: if no base URL line, such as `Anthropic base URL`, appears there, the configuration didn't reach the machine.